Renaming a secret prefix from `cma-server/prod/` to something else looks like a small edit, but on a self-hosted Claude Managed Agents server it cuts the server off from every vault credential secret written before the rename. A new `region`, `project`, `vault_url`, or `type` has that effect too, as does a new value for HashiCorp Vault's optional `mount` or `namespace`, an `address` for another Vault, or removing the block entirely. Only restoring the old values recovers access. All of these live in the `secret_store` section of the settings file, which you should choose once and leave alone.